### `return_code` was 0, yet the tool call never completed

*Our monitor flags runs by non-zero `return_code`. It missed a timed-out tool call. Why?*

The timeout is reported through `stderr`. When a programmatic tool call (one that Claude's code makes via the Claude API's code execution tool, `code_execution_20260120` or later) gets no result within about 4 minutes, the outcome can look like this:

```json
{
  "type": "code_execution_result",
  "stdout": "",
  "stderr": "TimeoutError: Calling tool ['query_database'] timed out (no response after 270s).",
  "return_code": 0,
  "content": []
}
```

In this example `stdout` is empty and `return_code` is 0, so your monitor should read `stderr` too. On models that support the feature, such as `claude-opus-5-6`, Claude receives that error and typically retries the call, so the same tool may be requested again.